Projects is a feature of Claude.ai. Its purpose is to streamline the workflow that a person follows when working with Claude, so that conversations become more organized and more efficient. A user of Claude.ai who hears the name Projects can connect it with those two benefits: better order across conversations with Claude, and a more efficient way of carrying them out.